**`scripts/sample_size_calculator.py` and non-inferiority trials**

`scripts/sample_size_calculator.py` is the sample size script in the clinical-trial-protocol skill of Anthropic's life-sciences GitHub repository. It has no option for a non-inferiority margin, so it cannot size a non-inferiority trial, meaning one designed to show that an intervention is not worse than control. Step 4 of the skill (Clinical Protocol Operations and Statistics) therefore tells Claude not to run the script for such designs. The rule applies whether the design is stated in Section 4 (Study Design) of the protocol or given by the user when asked for statistical parameters.